**Result events that close a call: custom, MCP and built-in tools**

`user.custom_tool_result`, `agent.mcp_tool_result` and `agent.tool_result` are the event types that Claude Managed Agents (beta) uses to close a call in a session with async tools, where the agent's scripts make the tool calls. The first closes a call to one of the agent's custom tools, the second an MCP tool call, and the third a built-in tool call. In each case the server writes the result with `is_error` set to `true`. The field is `isError` in the Java and PHP SDKs and `IsError` in C# and Go.